Organizations that use customer-managed encryption keys can now turn on surveys that ask their members how Claude is helping, while organizations with a HIPAA configuration currently cannot. That difference in availability applies to in-app surveys, the Claude Enterprise feature that shows members a short card at a natural break in chat, Cowork or Claude Code.